`allow_mcp_servers` is an optional boolean at `config.cloud.networking.limited` in `anthropic_beta_environment`, a resource of the Anthropic Terraform provider. It permits outbound access to the MCP server endpoints configured on the agent, beyond the domains listed in `allowed_hosts`. The default is `false`, and removing the attribute from the configuration keeps its current value.

```terraform
networking = {
  limited = {
    allow_mcp_servers = true
    allowed_hosts     = ["api.example.com"]
  }
}
```